**`org_entra_tenant_linked` event (Claude Enterprise audit logs)**

The `org_entra_tenant_linked` event records that a Microsoft Entra tenant was connected to a Claude Enterprise organization. Three fields appear in its event info:

- `entra_tenant_id`: the ID of the Microsoft Entra tenant.
- `signer_oid_hash`: a hash that identifies the Microsoft account that signed in.
- `role_template_id`: the ID of that account's Microsoft Entra role.

These values sit in the `event_info` column of the log. Audit logs exist for Enterprise organizations only.